At a regional hospital supplier, a C# desktop tool, a Go API gateway, a Java order system and a PHP storefront all call Claude. An architect wants declined requests resent to a backup model everywhere, but searching for one class name finds nothing in most SDKs.

The feature is the beta client-side refusal fallback middleware, which retries on `stop_reason: "refusal"`. Its name and its state object vary by language:

| SDK | Middleware | State | How the state is passed |
| --- | --- | --- | --- |
| C# | `BetaRefusalFallbackHandler` | `BetaFallbackState.Create()` | `using (state.Use())` |
| Go | `betafallback.BetaRefusalFallbackMiddleware()` | `&betafallback.BetaFallbackState{}` | `betafallback.WithBetaFallbackState(state)` |
| Java | `BetaRefusalFallbackInterceptor` | `BetaFallbackState.create()` | `RequestOptions.builder().fallbackState(state)` |
| PHP | `RefusalFallbackMiddleware` | `new BetaFallbackState()` | `fallbackState` request option, or the constructor's `state` |

C# calls it a handler and Java an interceptor, and the PHP class name has no `Beta` prefix. The PHP clients for Amazon Bedrock (`bedrock-mantle`) and Microsoft Foundry have no beta namespace, so retries there must be hand-written.